"Make me a one-pager on this supplier," a corporate strategy director types, naming a privately held manufacturer and saying nothing about who will read it. She wonders whether a private company will even work.

It will. The tear-sheet skill in the S&P Global plugin, part of Anthropic's anthropics/financial-services repository on GitHub, works for both public and private companies. A tear sheet is a concise single-company summary, and this skill builds it differently depending on the reader. It supports four audience types: equity research, investment banking/M&A, corporate development, and sales/business development.

Because she did not name an audience, the skill's instruction to Claude is to ask: "If the user doesn't specify an audience, ask." If she is sizing up the manufacturer as a possible target, she would answer corporate development. Someone preparing for a customer call with the same company would pick sales/business development.